The tres-asset-balance-validation skill, part of the TRES Finance plugin for Claude Code, links DeBank protocol positions to TRES positions using two criteria: a case-insensitive match on the first word of the protocol name, and overlap in token symbols between the children, meaning the position's underlying tokens. Where TRES data exists for a position token, the skill compares amounts, computes a delta % and assigns match, minor or major status. Where none exists, the token receives `position` status, shown as a purple badge.